**How to create a Claude profile on claude.ai**

A Claude profile is a personal page where you share your artifacts under a username that you choose. Profiles and usernames are a beta feature, included with the Max and Ultra plans for individual accounts, so these steps apply to subscribers on one of those two plans.

**Starting the setup**

1. At the bottom left of claude.ai, find your name or initials and select it.
2. Select **Create Claude profile**.

**Choosing a username**

Your username takes the form of an @name, and it is unique. You pick it yourself.

**Where the profile lives**

The profile is reached at a link on claude.ai that follows this pattern:

```
claude.ai/u/your-username
```

The address has three parts: the claude.ai domain, the segment `/u/`, and the username at the end. In the pattern above, `your-username` is a placeholder that stands for the name you picked, and it appears without an @ sign.

**What the profile is for**

Once you have a profile, you can share your artifacts on it. They appear on your own profile, the page that the `claude.ai/u/your-username` link points to. All of this is in beta, whether your plan is Max or Ultra.